A systems administrator at a publishing house keeps hearing that a feature worked in development and failed in production. When someone changes a server setting, nobody can easily say what changed or undo it.

Anthropic's Code Modernization Playbook names a practice for each problem. Infrastructure as Code (IaC), it says, ensures consistent environments from development through production, which addresses the mismatch between stages. GitOps practices provide auditable, reversible changes to both code and infrastructure, so a change can be traced and rolled back. The playbook lists both among the modern practices that eliminate manual handoffs and reduce coordination overhead. It says they create a foundation where experimentation becomes safe and failure becomes a learning opportunity rather than a crisis.